**Q: How does the runner inside the Modal Sandbox authenticate in the claude-quickstarts self-hosted sandbox demo?**

It uses a per-session token. In this demo from Anthropic's claude-quickstarts repository, `sandbox_runner.py` is the script that runs inside each Modal Sandbox. It decodes the sessions token from the `ANTHROPIC_WORK_SECRET` environment variable, builds the Anthropic client with that token, and then calls `handle_item()`:

```python
client.beta.environments.work.worker(...).handle_item()
```

`handle_item()` is the per-item form of the SDK's worker, which services the one work item that something else already claimed, here the webhook app. The sessions token is scoped to that single session, so a leaked one cannot claim another session's work. By default the environment key stays in the webhook function, because the agent runs arbitrary bash and can read whatever the Sandbox holds.